# Decision guide: how should Claude Desktop on 3P get Google credentials?

This guide applies when Claude Desktop on 3P (Claude Desktop set up for third-party inference) connects to Claude Models on Google Cloud (Anthropic managed), the Claude API that Anthropic operates and Google Cloud bills. Four authentication methods exist. Any of them needs a Google Cloud project that's set up for the service and Claude Desktop 19.9903.0 or later on each device.

**Does your own tooling already obtain Google access tokens?** Use a helper script. This is the only method where Claude Desktop finds the available models itself.

**Will you distribute a Google credentials file to devices?** Choose the credentials file method, and list the models yourself. If that file is a service account key, it is a long-lived secret, and anyone who can read it can act as the service account.

**Do your users have their own Google accounts and the gcloud CLI?** Choose gcloud sign-in. Here too, the administrator lists the models.

**Do your users have their own Google accounts, while you'd rather not install tools or hand out a credentials file?** Choose in-app Google sign-in. Each user clicks **Sign in with Google Cloud** in Claude Desktop and completes the sign-in in a browser, through an OAuth client that you create in your Google Cloud project. The user's Google token is stored by Claude Desktop on that user's device. You list the models for this method as well.

In-app sign-in raises the version requirement to Claude Desktop 19.28495.1 or later. Update every device to that version before deploying the method.